**Q: I wrote some formulas with openpyxl while trying the excel-demo agent from claude-agent-sdk-demos. I assumed openpyxl computes the results when it saves. Doesn't it?**

No. A file created or modified with openpyxl holds its formulas as strings, with no calculated values, because openpyxl preserves formulas but does not evaluate them. The xlsx skill in the excel-demo of anthropics/claude-agent-sdk-demos supplies a script called `recalc.py` to compute those values. It takes the path of the Excel file and an optional timeout in seconds:

```bash
python recalc.py <excel_file> [timeout_seconds]
```

To recalculate `output.xlsx` with a 30-second timeout, run:

```bash
python recalc.py output.xlsx 30
```

The skill treats this recalculation as mandatory for any workbook that uses formulas.